**Q: Same 80-second shutdown math for `claude self-hosted-runner orchestrator`?**

No. The shutdown timings for Claude Code self-hosted runners apply only to runner processes. That includes the `This runner needs up to 80s` startup figure at default settings and the advice to size the stop timeout from it. A stop timeout is how long a process supervisor waits after `SIGTERM` before killing the process.

The `claude self-hosted-runner orchestrator` process has its own timings. You size them through the `--shutdown-drain-sec` flag and the orchestrator's own stop timeout. If your self-hosted environment (public beta, Team and Enterprise plans) includes the orchestrator, work out its values separately instead of copying the number you chose for the runners.